Can a product offer an optional "custom instructions" box and still limit instructions the way Anthropic advises for a non-promptable offering? No: making it optional doesn't help, and the same goes for letting end customers alter the system prompt or select Claude's tools. On Claude Platform, where non-promptable offerings need product-enforced limits, the guardrail covering this is called "write every instruction yourself."